**Q: I assumed that changing an existing Bedrock agent from Go would be a PATCH or PUT request, but my request logs show POST. Did I call the wrong method?**

No, POST is what you should see. In the Anthropic Go SDK, the beta method `client.Beta.Bedrock.Agents.Update` sends POST /v1/agents/{agent_id}. Reading an agent uses the same path with a different verb: `client.Beta.Bedrock.Agents.Get` sends GET /v1/agents/{agent_id}.

Each method takes a context, the agent ID as a string, and its own params type. Both hand back `*anthropic.BetaManagedAgentsBedrockAgent` along with an `error`.

```go
// getParams is an anthropic.BetaBedrockAgentGetParams
current, err := client.Beta.Bedrock.Agents.Get(ctx, agentID, getParams)

// updateParams is an anthropic.BetaBedrockAgentUpdateParams
updated, err := client.Beta.Bedrock.Agents.Update(ctx, agentID, updateParams)
```